**A coworker makes whiteboards straight from Claude Code, but I can't find that command. What is it, and why don't I have it?**

Your coworker is using the `/whiteboard [brief]` skill, which makes a new Claude Whiteboards artifact from a short brief:

```
/whiteboard a service map of the checkout flow
```

Three things are required: Claude Code v2.1.323 or later, a session where artifacts are available, and an account where the Whiteboards template is available. When your organization has that template turned off, the command doesn't appear at all. In that case, ask an Owner to turn the template on.